Key names in Claude Code's keybindings file (`~/.claude/keybindings.json`) are parsed without regard to case. `K` and `k` are one binding, and `ctrl+K` is identical to `ctrl+k`. An uppercase letter therefore does not imply the Shift key. A binding for Shift and a letter needs the modifier spelled out:

```text
K          same binding as k
ctrl+K     same binding as ctrl+k
shift+k    Shift + K
```